Amara's research assistant switches models partway through some conversations and rewrites earlier turns in others. Thinking blocks go missing from the prompt, and she needs to tell which habit causes it.

The beta Messages API (`POST /v1/messages`) names the cause when she sends `anthropic-beta: thinking-binding-controls-2026-08-01`. Each removed block appears in the response's `input_transformations` array as a `thinking_dropped` entry with a `reason`. The value `model_binding_mismatch` means the block was created by a model whose reasoning the requested model may not read. The value `prefix_binding_mismatch` means the conversation before the block differs from the conversation it was created in. A prefix removal reaches further than one block: the rest of that turn's consecutive thinking blocks are removed with it, each reported with that same reason. Several adjacent `prefix_binding_mismatch` entries in Amara's log can therefore come from a single removal.